To see how many tokens each Claude model consumed per day in the first week of September 2026, group usage by model and split it into one-day buckets. Rows arrive with the biggest `total_tokens` at the top, and only model and day combinations that had usage appear. In Python:

```python
client = anthropic.Anthropic()

rows = client.beta.organization.analytics.usage.list(
    starting_at="2026-09-01T00:00:00Z",
    ending_at="2026-09-08T00:00:00Z",
    time_bucket_width="1d",
    group_by=["model"],
    limit=10,
)

for row in rows:
    print(row.starting_at, row.group.model, row.usage.total_tokens)
```

This `usage.list` call belongs to the beta Usage and Cost Analytics API.